**`mcp_servers` and `strict_mcp_config` (Python Agent SDK)**

`mcp_servers` on `ClaudeAgentOptions` in the Claude Agent SDK for Python takes MCP (Model Context Protocol) server configurations as a dict, or a path to a config file. Its default is `{}`. The companion flag `strict_mcp_config` defaults to `False`. When it is `True`, the servers passed in `mcp_servers` are used, and the project `.mcp.json`, user settings, plugin-provided MCP servers and claude.ai connectors are ignored. It maps to the CLI flag `--strict-mcp-config`.

```python
from claude_agent_sdk import ClaudeAgentOptions

options = ClaudeAgentOptions(mcp_servers="servers.json", strict_mcp_config=True)
```